Genomics, imaging and clinical datasets on cancer, neurodegenerative diseases, rare diseases and other subjects can be searched for from within Claude. These datasets come out of collaborative research projects and are found by searching Synapse. The Claude marketplace plugin that offers this kind of dataset discovery and exploration is called Synapse.org.